**Stderr from Claude Code hooks**

Stderr from a Claude Code hook that exits 0 never reaches Claude. A developer who wants to read it on events such as `PreToolUse` has to enable debug logging. For `PostToolUse` and `PostToolUseFailure` hooks, exiting 2 makes Claude see the stderr even though the tool already ran, which is the way to surface a warning:

```bash
echo "Warning: lint errors in the edited file" >&2
exit 2
```